**Q: I've been burned by big automated refactors before. How do I get Claude Code to show me its approach before it rewrites half the module?**

Ask for plan mode in the request itself, so that you get to review first. The template for a safe refactor in Anthropic's Claude Code communications kit reads:

```
refactor [module] to [goal] — use plan mode so I can review first
```

Fill in `[module]` with the code you want changed and `[goal]` with the outcome you're after, such as "refactor the auth module to remove the duplicated validation — use plan mode so I can review first." The same kit recommends starting in plan mode for anything that touches multiple files, and reviewing diffs before you commit.